Lars, a systems administrator, assumed that a garbled block list would make Claude Code block everything until he repaired it. A developer then shows him a model that was supposed to be barred and is still usable.

In Claude Code's managed settings, the organization's deployed policy, the deny lists `deniedModels` and `deniedMcpServers` don't fail closed (fall back to the most restrictive behavior) when wholly invalid. Claude Code drops the value with a warning. A dropped `deniedModels` blocks no models until it is fixed. `deniedMcpServers` is dropped because denying every server would block servers the policy never named.

One bad item does less damage: an invalid entry in `deniedMcpServers`, or a non-string entry in `deniedModels`, is stripped and the rest of the list is enforced.

After each edit, Lars now checks the startup dialog of invalid entries in an interactive session, or runs `claude doctor`.